**Is there a built-in way to make a Claude Managed Agent check and redo its own work? Mine needs to open one PR that meets our checklist.**

Yes, that's what an outcome is for. When a Managed Agents session has one checkable deliverable, such as a PR, a report or another artifact, the default kickoff is a `user.define_outcome` event in place of `user.message`. You supply a rubric, which is your checklist of criteria. The harness grades each iteration against it, and the agent revises until the work passes.

In the TypeScript SDK you send the event through `client.beta.sessions.events.send`, the same call used for ordinary messages. The optional `max_iterations` field limits the iterations, with a default of 3 and a maximum of 20.

Kick off with one event type or the other, never both.